The Private Equity plugin for Claude serves four jobs in private equity workflows, according to its marketplace listing on claude.com. It screens deals, it runs due diligence, it builds IC memos (documents prepared for an investment committee), and it tracks portfolio performance. The first three concern a prospective deal, and the last concerns companies already in the portfolio.